"Your data stays yours" is the heading under which Anthropic's Claude Platform page states its default on training: Anthropic does not use customer data from commercial deployments to train Claude. The statement is framed as a default and concerns commercial deployments. It appears beside Enterprise Frontier Safeguards and Residency among the platform's data controls.